**How do I get a Claude Code plugin command to produce documents in a consistent format?**

Use the "Template-Based Generation" pattern from the plugin-dev plugin's command-development skill in Anthropic's claude-plugins-official repository. The command loads a template bundled with the plugin next to the user's source file and asks for output that follows the template, which gives a standardized output format. The example `commands/gen-api-docs.md` applies this to API documentation:

```markdown
Template structure: @${CLAUDE_PLUGIN_ROOT}/templates/api-documentation.md

API implementation: @$1

Generate complete API documentation following the template format above.
```

Both files come in through the `@` file reference syntax, and `$1` is the API file passed as the argument. The prompt also lists required content: endpoint descriptions with HTTP methods, request/response schemas, authentication requirements, error codes and handling, curl usage examples and rate limiting information.